**Architecture decision record: manual credentials for our first MCP tunnel**

**Status:** accepted.

**Context.** Our build-status MCP server lives in a private network, and we want MCP requests from Anthropic to reach it. MCP tunnels on Claude Platform do this over a connection that our own network opens. The feature is a research preview, and our request for access has been granted. We are using the Claude Platform feature, and the separately documented MCP tunnels for Claude Enterprise are out of scope here.

We will run one tunnel, served by one tunnel stack: the proxy container (Anthropic's routing component) plus the cloudflared container (the outbound connector). A stack serves a single tunnel. If we need more availability, we replicate this stack across hosts.

**Options.**

1. *Programmatic access.* The Helm chart calls this Managed mode and makes it the default (`setup.enabled: true`). No long-lived secret is copied by hand, but it requires a Workload Identity Federation rule with the `workspace:manage_tunnels` scope.
2. *Manual.* The chart calls this External mode, and deploy instructions label it "Without programmatic access".

**Decision.** We have no federation rule with that scope, so we take option 2 and override the default explicitly:

```yaml
setup:
  enabled: false
```

**Consequences.** The setup component, which would otherwise provision credentials, does not run. The work falls to us:

- Copy the tunnel token from the Claude Console.
- Generate a CA and a server certificate, for which we will use `openssl`.
- Register the CA in the Console.
- Provide the token and the certificate to the stack as secrets.

We accept that a person handles the token during this process, which option 1 would have avoided.